`client.Beta.Sessions.New` is the Go call where a Claude Managed Agents session receives credentials for its agent's MCP server URLs. A vault is a store of such credentials, and the call attaches one or more vaults by ID through the string slice `VaultIDs`. The same `anthropic.BetaSessionNewParams` value also carries `Agent` and `EnvironmentID`.

```go
session, err := client.Beta.Sessions.New(ctx, anthropic.BetaSessionNewParams{
    Agent:         anthropic.BetaSessionNewParamsAgentUnion{OfString: anthropic.String(agent.ID)},
    EnvironmentID: environment.ID,
    VaultIDs:      []string{vault.ID},
})
```

The agent definition itself holds no auth for those servers.